The ai-governance-legal cold-start interview, from Anthropic's claude-for-legal repository, tailors its scenario prompts to whether a company builds AI products or deploys AI tools. For deployers and internal use it offers five: an HR team using AI to screen resumes before a recruiter looks at them, a manager summarizing performance review notes before writing their own, customer support drafting responses that a human reviews and sends, finance flagging anomalies in expense reports, and legal using an AI assistant to first-draft NDAs.